For a test of a campus help kiosk, a QA engineer wants to check the third turn of a chat without running the first two live. Can she type Claude's earlier reply herself? A colleague warns that Claude Opus 5.6 rejects made-up replies.

The Messages API lets developers write `assistant` messages. Position decides how one is treated: last in `messages`, it is a prefill (text that Claude continues), and Claude Opus 5.6 answers a prefill with a 400 error. Anywhere else, it isn't a prefill. This Python SDK request ends with a `user` message, so it contains none:

```python
import anthropic

message = anthropic.Anthropic().messages.create(
    model="claude-opus-5-6",
    max_tokens=1024,
    messages=[
        {"role": "user", "content": "Hello, Claude"},
        {"role": "assistant", "content": "Hello!"},
        {"role": "user", "content": "Can you describe LLMs to me?"},
    ],
)
print(message)
```

Dropping the final `user` message would turn "Hello!" into a prefill.